**Questions and answers: limits the lead-triage skill places on Claude**

The lead-triage skill in Anthropic's small-business plugin ranks HubSpot leads, and several of its rules govern spending, writing and disclosure.

*Will it spend enrichment credits without asking?*
No. Enrichment, which means looking up company details from a lead's email domain through Apollo or Clay, is metered at a credit cost per row. The skill tells Claude to give the number of leads involved and ask the owner once. A yes covers that run only.

*What happens after a no?*
The flat-score ladder applies, as it does when no lead-data connector is present. This is a fallback ordering built on tie-break fields, among them `hs_is_unworked` (`true` when nobody has touched the lead), `hs_buying_role` and `jobtitle` for authority, and `num_associated_deals`, where a lead with pipeline attached ranks above one without.

*Does enriched data get saved to HubSpot?*
Not by this skill, which instructs Claude never to write enriched fields back to the CRM. The values are scored with the ordinary company-fit table and the rows are marked "fit from enrichment" in the caveats. An owner who wants company records created is offered a `crm-autopilot` hygiene run afterward, behind that skill's write gate.

*Does it read every note?*
Not always. So that the HubSpot API is not flooded, every lead is first scored provisionally without the note-keyword signal. Notes are then fetched for the top ~25 leads, or for all leads with `num_notes` > 0 when fewer than 25 have notes, at one page per lead, newest first. A keyword hit adds +15. Where notes existed but went unfetched, Claude must say so in the caveats and must not claim they contained nothing.